Four cases escape the `ant` CLI's rule against new runtime checks: a null check on an optional value; a value deciding a security or permission question; a tool runner parsing a model's tool input into the tool's declared type; and a read into an error body that may not be an object and would otherwise throw, whose fields still pass through as-is. Otherwise, if code could continue without it, a new check of an API response (a model's tool input included) or type check of input the caller's types cover is Important. Idiom, robustness or a clearer error for a failing value doesn't justify it, says REVIEW.md in anthropics/anthropic-cli.